MakeBox Telegram Bot MCP, the plugin that connects Telegram bots to Claude, is listed in the Claude marketplace with the developer tier Verified. The marketplace defines that tier in terms of the developer: Verified plugins come from developers whose identity Anthropic has verified. For this plugin, the developer in question is MakeBox AI, the maker named on the listing.